Vaults, the per-end-user credential collections in Claude Managed Agents (beta), enforce two rules on their contents. The first is size: one vault takes no more than 20 credentials. The second is uniqueness of keys among active credentials. An MCP credential is keyed by its `mcp_server_url`, and an environment variable credential is keyed by its `secret_name`, the name of the variable. No two active credentials in the same vault may share a key, and a create request that repeats one returns a 409.